**Runbook: draining an agent worker before a restart**

*Scope:* workers that run conversations with async tools on the Claude Messages API. A slow call is answered at once with a `tool_result` of `status: "running"` and later with its outcome. Claude calls the wait tool (`wait`) when it has nothing else to do until a result arrives, and the worker may hold that call, meaning leave it unanswered for a while.

Restarting with calls in flight is permitted, since the API has no rule that an async call must end. Closing those calls falls to the worker whenever the conversation may be sent again and the true outcome can't be delivered anymore.

For each open conversation:

1. Store any final results that arrived but weren't sent.
2. Stop the work behind each running call.
3. Write a `failed` result per running call. Its `content` begins with the job ID or another identifier, continues with unsent output, and ends with `This tool call was stopped before it finished. Its outcome is unknown.`
4. Inspect the last response in `messages`. Every `tool_use` block there that lacks a result gets one in the same message. A held wait call gets `A result arrived.`

*Workers built on the example Python loop:* the loop based on the docs tutorial "Build an async tool loop" does steps 1 to 3 in its `finally` block, which runs on every exit, a failed request or an error during a wait included. Step 4 finds no wait call there. That loop stores a response only once all of its calls have results, so a held wait call hasn't reached `messages` when the loop stops.